An agent session that needs a particular effort level gets it through an override of the agent's model settings, and the unit that this override covers is the session. This is the route to take in Managed Agents on Claude Platform, because the turn-by-turn option is missing there. Changing effort partway through a conversation with a `system` message, known as per-message effort, is a Messages API beta on select models and is unavailable for Managed Agents.